**Admin card tools in the Navan plugin for Claude**

Navan's listing in the Claude marketplace names six admin tools for cards, which fall into three pairs of a search tool and a read tool:

```
expense___admin_searchCards
expense___admin_readCard
expense___admin_searchPurchaseCards
expense___admin_readPurchaseCard
expense___admin_searchPurchaseCardRequests
expense___admin_readPurchaseCardRequest
```

The pairs are named for cards, purchase cards and purchase card requests. The search tools use the plural noun and the read tools use the singular. Cards are also among the records that the Navan listing says users can query and analyze via Claude.